The **Auto mode server** row in Claude Code's `/status` output confirms whether auto mode checks, which review Claude's actions before they run, are running for the main conversation. The test applies to a direct connection to Claude Models on Google Cloud (Anthropic managed) and needs Claude Code v2.1.319 or later. Send a prompt in auto mode, wait for the reply, run `/status`, and look for `Enabled` in that row. Connections through a gateway or proxy are verified differently, with the "Debug auto mode checks" procedure.